**Comparison: the `/security-review` command and the security review GitHub action in Claude Code**

Claude Code gained two security review features in Anthropic's August 6, 2025 release. One is a command that a developer runs at the terminal, and the other is a GitHub action that works on pull requests (PRs).

| | `/security-review` command | GitHub action |
|---|---|---|
| How it starts | A developer runs it | Once configured, it triggers automatically on new pull requests |
| What it examines | The codebase | The code changes in the PR |
| Route to a fix | The developer can ask Claude Code to implement fixes for each identified issue | Inline PR comments include recommendations for fixes |

The command is driven by a specialized security-focused prompt. Among the common vulnerability patterns it checks for are dependency vulnerabilities, insecure data handling, authentication and authorization flaws, cross-site scripting (XSS) vulnerabilities and SQL injection risks.

The action applies customizable rules that filter out false positives and known issues. It integrates with an existing CI/CD pipeline, and a team can customize it to match its own security policies.

Anthropic describes a different benefit for each. Fixing issues straight after the command reports them keeps review in the inner development loop, where, the company says, problems are caught early and are easiest to fix. The action, according to Anthropic, creates a consistent security review process across an entire team, so that no code reaches production without a baseline security review.